**Claude Security GitHub Actions job in public repositories**

The Claude Security plugin's GitHub Actions job, which scans pull requests for vulnerabilities, carries a disclosure risk in a public repository. Three of its outputs can reveal a live vulnerability: the review, the job summary, and the job's report artifact. To keep findings private, run the plugin's scan in your Claude Code session instead.